A software architect at a telehealth startup is sketching how the company's app will talk to Zoom Contact Center. Her goal is a structure that survives library updates without crashes spreading through the codebase.

Three defensive design rules appear in the Contact Center versioning reference of the partner-built Zoom plugin, found in Anthropic's knowledge-work-plugins repository. Feature-detect methods and events before calling them, that is, check that they exist. Keep adapters, a translation layer, between the application's domain model and SDK payloads. Avoid hard-coding assumptions about optional fields.

These rules sit beside the drift patterns the reference documents, such as API shapes differing between docs and generated references and event naming differing between product surfaces. In her design, SDK data enters through adapters, calls are guarded by existence checks, and no optional field is treated as guaranteed.